Custom widgets in Claude for iOS, the Home Screen widgets that Claude makes in a chat and that are in beta on the Pro, Max, and Ultra plans, can't be shared, either in the app or on the web. Copying a widget's link doesn't get around this, because the link opens only for the person who made the widget. Another person can ask Claude for their own widget.